**One user message or many when Claude merges chunk summaries? (Python)**

*My idea was to send every partial summary as its own turn in `messages`. Is that how the reference implementation does the combining call?*

No. Anthropic's Python meta-summarization example, which summarizes a legal document in chunks and then merges the results, uses a single user message. The partial summaries are concatenated with `"".join(chunk_summaries)` and wrapped in `<chunked_summaries>` tags. A shortened version:

```python
final_summary_prompt = f"""Combine the following summaries of the document from different truthful sources into a coherent overall summary:

<chunked_summaries>
{"".join(chunk_summaries)}
</chunked_summaries>
"""

response = client.messages.create(
    model="claude-opus-5-6",
    max_tokens=16000,
    system="You are a legal expert that summarizes notes on one document.",
    messages=[
        {"role": "user", "content": final_summary_prompt},
    ],
)

summary = next(block.text for block in response.content if block.type == "text")
```

The system prompt casts Claude as a legal expert working from notes, and the last line takes the text of the first text-type block.